Calls from Claude to a bike-share operator's dock-status MCP server fail now and then, and the proxy's logs say too little to explain why. The developer tries to recall whether the word for more detail is "verbose" or "trace".

Neither word is on the list. The Claude Enterprise MCP tunnel stack's proxy, `mcp-proxy`, has a `log_level` setting that accepts four values: `debug`, `info`, `warn` and `error`. When the field is unset, the level is `info`. For troubleshooting, the developer picks `debug`. On Docker Compose, the line goes in `config/mcp-proxy.yaml`:

```yaml
log_level: debug
```

A Helm install takes the same field under `gateway.config` in `values.yaml`. In both cases the edit to a running install needs the change applied afterward. Spell the key exactly, because `mcp-proxy` doesn't start when its configuration holds an unrecognized key.